**Q: I saw a Code with Claude talk listed about designing multi-agent systems. What does the product in it actually do?**

The Code with Claude session "Designing multi-agent systems: when to split, when to sandbox, what to ship" is built around a documentation generator. A user supplies one of two inputs: either they connect a GitHub repo, or they paste a URL. What comes back is a fully branded documentation site, generated by Claude. The session's description presents the product as a multi-agent system, meaning that the work is divided among several agents. In particular, the agents that do the understanding are kept apart from the agents that do the writing.